**Can my plan or cloud platform run script-orchestrated agents?**

A team that reaches Claude through Microsoft Foundry, Amazon Bedrock or Google Cloud's Agent Platform can have Claude Code run a large set of subagents from an orchestration script. So can a developer with Anthropic API access, or a subscriber on any paid plan. The feature they all have in common is called dynamic workflows, and using it takes a Claude Code CLI at v2.1.154 or above.